**Q: My tool already passes exceptions back as text. Going by the cookbook's tool evaluation results, what would make those errors more useful to an agent?**

Add guidance on the fix. The Python `calculator` in the Claude Cookbook "Tool evaluation" notebook (September 10, 2025) returns the raw exception text:

```python
except Exception as e:
    return f"Error: {str(e)}"
```

In the sample report, with the notebook's model set to `claude-sonnet-4-6`, the agent said these messages helped identify syntax issues but gave no guidance on how to fix them. It recommended error messages that suggest alternatives when a function isn't available. The calculator lacked `sqrt()`, for instance, and the agent had to arrive at the power operator with exponent 1/2 itself.